**Telling expected results from new ones**

After a gene expression analysis, a researcher often needs to know which results are already established and which are new, in order to pick the directions most worth pursuing. Someone studying extracellular matrix proteins in pediatric liver, for instance, may want citations for the well-understood proteins and a separate account of components with no known function there. A follow-up prompt asking Claude to search PubMed addresses this need; the step is called literature validation.